# Troubleshooting Claude Code: four problems tied to the releases of October 30 and 31, 2025

Begin by running `claude --version`, since each entry depends on the installed version.

### API key errors on a Mac
**Condition:** the platform is macOS and the keychain is locked.
**What to do:** unlock the keychain with the command that Claude Code began suggesting in version 2.0.30 (October 30, 2025):

```bash
security unlock-keychain
```

### Search returns no results and config discovery fails
**Background:** version 2.0.30 resolved this issue by removing support for custom ripgrep configuration.
**What to do:** move to 2.0.30 or later, and do not expect a custom ripgrep configuration to be supported there.

### An SSE MCP server is unavailable on the native build
**Background:** SSE MCP servers, meaning Model Context Protocol servers that use the SSE transport, were enabled on the native build in version 2.0.30.
**What to do:** update a native build that is older than that version.

### alt+m no longer switches modes on Windows
**Condition:** Claude Code runs from the native installation on Windows.
**Background:** version 2.0.31 (October 31, 2025) replaced alt+m with shift+tab as the mode-switching shortcut for that installation.
**What to do:** press shift+tab.

### A related check for Vertex users
Web Search support on Vertex was added in version 2.0.31, and it applied to supported models only. When Web Search is missing on Vertex, check both the Claude Code version and whether the model in use is a supported one.